**When quality falls late in a Claude Code session**

Answers can get worse deep into a long Claude Code session, with the earliest parts of the conversation no longer clearly visible to Claude. This happens because the model can take in only a limited amount of text at one time, and the session has reached that ceiling. The ceiling is called the context window. To see it coming, watch the live indicator in Claude Code that shows how much of the window is in use.